**Q: Duplicates and blank fields all over our HubSpot CRM. Which skill in HubSpot Skills - Automations.app checks for that?**

Use `hubspot-crm-data-quality`. This skill, included in the HubSpot Skills - Automations.app plugin on the Claude marketplace, audits the records in a HubSpot CRM. Duplicate records and missing CRM fields, the two problems you describe, are both on its list. The same audit also covers contacts, companies, deal associations, and owners. Its listing describes the work as an audit: "Audit HubSpot contacts, companies, deal associations, duplicate records, owners, and missing CRM fields."